**Q: I've been poking around the Anthropic Terraform provider and found a `configs` list under the MCP toolset of my Bedrock agent. What does each item in that list hold?**

Each entry holds three read-only attributes. The data source in question is `anthropic_beta_bedrock_agent`, which represents a Managed Agents agent on Amazon Bedrock, and `tools.mcp_toolset.configs` is an Attributes List. An entry has `name` (String), `enabled` (Boolean) and `permission_policy`, which is the permission policy for tool execution. Under `tools.mcp_toolset.configs.permission_policy` you will find the nested attributes `always_allow`, `always_ask` and `auto`. The server's name is not part of an entry; it sits one level up, in `tools.mcp_toolset.mcp_server_name`.